# Decision guide: blocking a claude.ai connector in Claude Code

Administrators who want to keep a claude.ai connector (an MCP server set up in claude.ai) out of Claude Code should first ask where developers run their sessions, because no single control behaves the same everywhere.

**Terminal, VS Code, JetBrains or Agent SDK?** Claude Code fetches connectors from claude.ai in these sessions, so its connector settings and the managed MCP configuration apply. Add a single connector to `deniedMcpServers`, or turn off all fetched connectors:

```json
{
  "disableClaudeAiConnectors": true
}
```

**Cloud sessions?** Don't rely on an allowlist or denylist entry for the connector's URL. The cloud host can pass the connector in under a different URL, so the entry may not match. Set an allowlist limited to managed settings, for example in server-managed settings, that names only your own servers by `serverUrl` or `serverCommand`. Connectors that a cloud host delivers stay on when `disableClaudeAiConnectors` is set.

**Claude desktop app, local or SSH sessions?** The app delivers connectors in-process, and neither the allowlist nor `managed-mcp.json` filters them. These controls do work:

- A denylist entry in managed settings, on Claude Desktop v19.9903.0 or later.
- `disableClaudeAiConnectors` in managed settings, on Claude Desktop v6.6395.0 or later. Some connectors Anthropic adds with no sign-in, such as Claude Docs, remain on.
- `blocked` entries in the organization's connector tool controls. If every tool on a connector is blocked, the desktop app skips that connector.

Weigh the last option carefully. The `blocked` setting also applies in claude.ai chat, so it can't remove a tool from the desktop app's sessions while leaving it usable in chat.